A bookkeeper at a small landscaping firm spends most afternoons in spreadsheets: fixing formulas, tidying exports, and assembling a monthly dashboard for the owner. She uses Claude and wonders whether one add-on covers this whole range of chores.

Google Sheets Skills - Automations.app is a plugin in the Claude marketplace that matches her list. It is made by Automations.app and filed under the Databases category. Its listing describes it as 12 Google Sheets skills for formulas, QUERY, lookups, cleanup, pivots, dashboards, forecasts, validation, imports, audits, and read-only Sheets API planning. Her formula fixes, cleanup jobs and dashboards all appear among those topics. To get it, she opens the plugin's marketplace page and chooses "Add to Claude", which opens in a new tab.